What happens when a caller of Claude Models on Google Cloud (Anthropic managed) requests `GET /v1/models` without holding `models.list`? Google Cloud answers with HTTP 403. The same rule covers the whole API: one route, one required permission, and a 403 error whenever that permission is missing. These checks are handled by Google Cloud IAM, and the permissions belong to the service named `claude.googleapis.com`.